**The CMEK integration guide and the key validation value**

The CMEK integration guide describes the key configuration required to use a customer-managed encryption key (CMEK) with a Claude API Workspace. For organizations that are not on Claude Platform on AWS, this configuration includes a separate value used during key validation, distinct from the Workspace's `compartment_id`, which identifies its encryption compartment. Claude Platform on AWS is the exception: it has no such separate value, and the organization's own key is validated against the Workspace's `compartment_id` when attached.